The Environments Work endpoints are what your worker calls when you run Claude Managed Agents self-hosted sandboxes on Claude Models on Google Cloud (Anthropic managed). On that platform the feature is in beta for all models, with one condition attached: you write the worker yourself instead of running a prebuilt one. Your worker, the process that claims sessions and executes tool calls, calls those endpoints directly and authenticates with Google Cloud credentials. Environment keys generated in the Claude Console don't work there.